**Worked example: a contract-review assistant on the Anthropic Messages API**

A developer is building a chat tool in which staff paste a contract and ask Claude follow-up questions. Three points from the evaluation in the Claude Cookbook guide to retrieval augmented generation (published July 2, 2024, in the Claude 3 era) shape the build.

**Step 1: assign a role.** Role prompting tells Claude what professional perspective to take. The evaluation's reference answer held that a specific role context such as General Counsel, supplied with XML tags, helps Claude catch critical legal issues and risks that could otherwise slip by during contract analysis. The developer writes a prompt along these lines, with illustrative tag names:

```
<role>You are the General Counsel of this company.</role>
<contract>[contract text]</contract>
Identify the critical legal issues and risks.
```

**Step 2: carry the conversation.** After Claude's first review, a user asks which risk is most serious. Sending that question alone would leave Claude without the contract or its own earlier analysis, because the Messages API is stateless. The second request must hold the complete history: the original prompt, Claude's review and the new question. Every later request grows in the same way.

**Step 3: test the prompt.** One good review shows little about the next contract, so the developer turns to the Evaluation tool for prompts, which a generated answer in that run described as being in beta. The developer rates individual results, checks whether quality stays consistent from one input to another, and looks for edge cases where the prompt does poorly. Patterns across those results guide the revisions toward a more robust and reliable application.